While tearing down Claude's private link to a warehouse robotics dashboard, an engineer finds pods from a setup attempt that failed long ago. The install is managed by Argo CD, and he has already deleted its Secrets.

When a failed setup Job or its pods remain during removal of a Claude Enterprise MCP tunnel, one command removes the Job and its objects:

```bash
kubectl delete job,sa,role,rolebinding,netpol -n mcp-tunnel \
  --field-selector metadata.name=mcp-tunnel-setup
```

The field selector limits the deletion to objects named `mcp-tunnel-setup`. The command assumes the install name `mcp-tunnel`, and an install with another name uses its own in each place.

One object is still there afterward. With Argo CD, if an object stays, the fix is to remove its `argocd.argoproj.io/hook-finalizer` finalizer, for example with `kubectl edit`.